# Comparison: The Road Trip Planner Before and After Its Move

The road trip planner is an example app for Claude Managed Agents, Anthropic's hosted runtime in which an agent and a sandboxed environment are defined once and then run in sessions. It has existed in two repositories, first anthropics/claude-cookbooks and now anthropics/claude-quickstarts. Both versions demonstrate the same four features. The move changed three things: setup and teardown, configuration, and the directory name.

| | Old version (claude-cookbooks) | Current version (claude-quickstarts) |
|---|---|---|
| Directory name | `roadtrip_planner` | `roadtrip-planner` |
| Setup | `npm run setup` | `./agents/setup.sh` and the `ant` CLI |
| Teardown | `npm run teardown` | `./agents/teardown.sh` |
| Configuration file | `.env.local` | `.env` |
| Resource ID names | `ROADTRIP_PLANNER_*` | `CLAUDE_*` |

**Setup and teardown.** Neither npm command carried over. Both are gone from the current version, and the two shell scripts under `agents/` do those jobs.

**Configuration.** This counts as one change with two parts. The file that holds the settings is `.env` in place of `.env.local`, and the IDs of the app's resources begin with `CLAUDE_` in place of `ROADTRIP_PLANNER_`. Two of the new names are `CLAUDE_AGENT_ID` and `CLAUDE_VAULT_ID`.

**Directory name.** The difference is one character. An underscore joined the two words in claude-cookbooks, and a hyphen joins them in claude-quickstarts.